Security teams often track work in tools they already run, so vulnerability findings need a way out of the scanner. For Claude Security, the beta capability on Enterprise plans, a team can have new-finding events pushed to its systems, read findings from its own tooling with a personal access token, or ask Claude and Claude Code to retrieve them. Those routes are webhooks, the Claude Security API, and the Claude Security connector (MCP), respectively.